Comparing a dashboard built on the Compliance API's Security posture results with the Security posture page invites two surprises. Timing is the first: the API call and the page load each re-evaluate all controls, so a setting edited in between, or readable for just one of them, shifts the numbers. Layout is the second: the page arranges controls by product using more than sections, and the response cannot reproduce that. Subtotals are still possible, with rows unlike the page's, using the response's single grouping field, `section`.